A museum gift shop's product-copy tool has a logging wrapper that handles Claude's unprocessed HTTP replies, and its functions carry type hints for those replies. The developer wants to locate all of this code ahead of an upgrade of the `anthropic` Python SDK from 0.x to 1.x.

Three strings cover it. `with_raw_response` finds the raw-response call sites. `LegacyAPIResponse` and `_legacy_response` find annotations and imports of a class that 1.x removed.

```bash
rg -n -F "with_raw_response" src/
rg -n -F "LegacyAPIResponse" src/
rg -n -F "_legacy_response" src/
```

The searches leave out virtualenvs, build output and vendored code. Hits in tests, README snippets and notebooks within scope are edited along with the call sites. A type checker such as `pyright` or `mypy` flags nearly all required edits once 1.x is installed.